Services at a parking-garage operator already call its self-hosted Claude Managed Agents server with tokens. The administrator has just registered a native application for command-line sign-in and needs to tell the server about it.

Two fields go into the existing issuer entry, the identity provider's block under `auth.issuers` in the settings file:

```yaml
login_client_id: 0oa1b2c3d4e5f6g7h8i9
login_scopes: [openid, cma-server.access]
```

`login_client_id` identifies the registered application. `login_scopes` depends on another field of the same entry, `audiences`, which lists the values that a token's `aud` claim can carry, such as `api://cma-server`. The scopes must be the ones that the provider needs in order to issue a token whose `aud` is in that list, so the values shown are an example.

After saving the file, the administrator restarts the servers. Developers then run `cma-server-admin login`.